Marisol runs a small landscaping design firm and has just ended a video meeting with two people from a prospective client. One of them is new to her, and she wonders what her assistant tools would do with a stranger on the invite when she asks to record the meeting in her sales database.

Anthropic's small-business plugin, in the GitHub repository anthropics/knowledge-work-plugins, covers that case. Its crm-autopilot skill includes a worked example, `log-call-happy-path.md`, showing the skill's call path: logging a finished calendar meeting to HubSpot when one attendee isn't yet a HubSpot contact. The file is at `small-business/skills/crm-autopilot/reference/examples/log-call-happy-path.md`.

The names in it are made-up sample data: Sarah Lin, an existing contact; Ben Rivera, who is missing from HubSpot; the company Acme; and the deal "Acme Q2 Expansion". They stand in for whoever appears on Marisol's own invites.